A security analyst at a robotics company closed every network setting she could find in Claude Code, yet a developer's mod still downloads firmware files. The mod, a plugin that runs code inside Claude Code, launches a command-line download tool to do it.

That path falls outside Claude Code's network controls. The organization's WebFetch policy, `CLAUDE_CODE_DISABLE_WEB_FETCH`, `WebFetch` deny rules, an `http.fetch` hook in a policy mod, and `CLAUDE_CODE_DISABLE_NONESSENTIAL_TRAFFIC` all miss a program that a mod starts with `$.process.run`. Such a program reaches the network with the user's own access.

She can inspect a mod without running it. The `calls:` line in this command's output lists the mods API methods its code calls:

```bash
claude plugin validate ./some-mod
```

To limit a user's mod, she can keep it from loading with `allowManagedModsOnly` or handle its calls in a policy mod.